An inclusion proof, in the beta transparency log for Access Transparency, shows that one event is part of your organization's append-only, signed record. The Compliance API serves it at `GET /v1/compliance/transparency_log/inclusion`. The endpoint takes two query parameters. `leaf_index` is a required integer of zero or greater that gives the event's position in the log, and `organization_id` is an optional string. Access Transparency is available to eligible customers, and endpoints and response shapes can change during the beta.